An event planning app unlocks a venue availability check only during the booking stage of a chat. The check is slow, and users sometimes leave that stage before it finishes. The developer worries that taking the tool away will strand the pending answer.

Mid-conversation tool changes, a beta feature of the Claude Messages API, work with async tools here. A custom tool defined by a `tool_addition` block can have async calls. After a `tool_removal` block withdraws that tool, a call already made still accepts late results, the results that arrive after its first one.

The app adds the venue check with `tool_addition`, withdraws it with `tool_removal` when the stage ends, and delivers the availability as a late result. One caution applies on a message thread: expect a `thread_not_found` 404 error for running or late results of a tool that `tool_addition` defined.